A game studio's infrastructure engineer wants the team's Claude Code traffic to reach Claude models in the studio's own Google Cloud project, without pasting a credential into a config file.

Claude apps gateway handles this in `gateway.yaml`. An upstream with `provider: vertex` points at Google Cloud's Agent Platform, and the empty `auth: {}` tells the gateway to use Application Default Credentials from the service account it runs as. The worked example below assumes Cloud Run behind an internal Application Load Balancer, and it is a starting point to adapt rather than a supported production deployment:

```yaml
listen:
  host: 0.0.0.0
  port: 8080
  public_url: https://claude-gateway.internal.example.com
  trusted_proxies: [169.254.0.0/16, <your-proxy-only-subnet-cidr>, <your-load-balancer-ip>]
upstreams:
  - provider: vertex
    region: <your-region>   # one that offers your models, or global
    project_id: <your-project>
    auth: {}
```

`public_url` is the external `https://` origin, and `trusted_proxies` lists the front end's addresses. Set `region` to `global` or to a region offering each model the developers use. The service account needs `roles/aiplatform.user`.